**Q: If I leave effort unset on Claude Opus 4.8, what level do I get? And does it think on every single turn?**

The effort parameter defaults to `high` on Claude Opus 4.8. That default holds across all surfaces, so Claude Code and the Messages API both start from `high`.

As for thinking, no, it doesn't happen on every turn. When adaptive thinking is enabled, Claude Opus 4.8 triggers reasoning only on turns that need it. Compared with Claude Opus 4.7 running at the same effort level, the result is fewer wasted thinking tokens.